A bakery chain's developer is moving a "plan tomorrow's bake" job off an old scheduler whose patterns include seconds. The shops want it at 4:30 PM Pacific on weekdays, all year.

In Claude Managed Agents (beta, `managed-agents-2026-04-01`), a scheduled deployment runs an agent on a recurring `schedule`. Its `expression` is standard POSIX cron with five fields, `minute hour day-of-month month day-of-week`, and minute-level granularity is the finest available. Its `timezone` is an IANA identifier:

```json
{"type": "cron", "expression": "30 16 * * 1-5", "timezone": "America/Los_Angeles"}
```

Matching uses literal wall-clock time, so the hour needs no seasonal edit. For example, `"0 20 * * *"` in `America/New_York` fires at 8:00 PM local under either EST or EDT. Times in the 1-3 AM local window are the exception, since they can be skipped or doubled on clock-change days. The response's `schedule.upcoming_runs_at` confirms how the schedule parsed.